A rule like "treat Finance members on the web app differently" needs two pieces of information: who sent the request and where it originated. Group membership arrives as entries such as `{ "name": "Finance" }` in `actor.groups`, next to `actor.email_address` and `actor.id` (for example `user_01AbCd...`, unchanged across one account's requests). Any of the three may be null, and `actor.type` is `"user"`. The origin arrives as `source.application` for the Claude product and `source.client` for the app kind. Both objects are part of the Inference hooks prompt frame, sent to AI security servers of Claude Enterprise organizations.